To watch a Minecraft bot mine through its own eyes while a run is under way, a participant opens a local web page that pairs the first-person view with the inventory and a diamond count that updates live. A fallback exists at `localhost:3007`. The main address, in Anthropic's Agent Battle workshop on Claude Managed Agents, is `http://localhost:8088/view`.